**Why would an LLM gateway rule out dictation in Claude for M365?**

*I administer our Office deployment, and Claude for M365 goes through our LLM gateway. What does authentication have to do with a microphone?*

The link is where prompts go. In third-party environments, such as an LLM gateway, Amazon Bedrock, Google Cloud Vertex AI, or Microsoft Foundry, Claude for M365 does not send prompts to Anthropic directly. Dictation works by streaming audio to Anthropic's transcription service, and spoken audio is effectively a prompt. For that reason, dictation isn't offered with third-party authentication; it is available only to organizations using direct Claude authentication. Your users can rely on their operating system's built-in dictation or their Office application's dictation feature.